**`response.usage.model_dump_json()` in the Anthropic Python SDK**

`response.usage.model_dump_json()` returns the usage object of a Claude Messages API response as JSON, ready to print after `client.messages.create(...)`. Three fields in the output describe prompt caching: `cache_creation_input_tokens` for tokens written to the cache, `cache_read_input_tokens` for tokens read from it, and `input_tokens` for the uncached input.

```python
client = anthropic.Anthropic()

response = client.messages.create(
    model="claude-opus-5-6",
    max_tokens=1024,
    system=[{
        "type": "text",
        "text": "...long system prompt",
        "cache_control": {"type": "ephemeral"},
    }],
    messages=[{"role": "user", "content": "Summarize the main points."}],
)
print(response.usage.model_dump_json())
```